A legal operations manager is hunting for three things: a letter her company sent to a debtor, a regulator's letter that arrived last month, and the emails drafted to outside firms two weeks ago. None of them is under `matters/`.

The Litigation Counsel Plugin (`litigation-legal`) in Anthropic's claude-for-legal repository keeps three more top-level folders. Outbound demands go in `demand-letters/[slug]/`, which holds `intake.md`, `draft-v1.docx` and `checklist.md`. Incoming demands, subpoenas and regulator letters go in `inbound/[slug]/`, which holds the received file as `incoming.[ext]`, the `triage.md` analysis, and `response-v1.docx` if there is a response. Weekly outside-counsel status drafts go in `oc-status/[YYYY-MM-DD]/`, a folder named by date that contains `_summary.md` plus one `[slug].md` email per matter.

Her debtor letter is therefore in `demand-letters/`, the regulator's letter in `inbound/`, and the emails in the dated `oc-status/` folder.